Before connecting his meeting recordings to Claude, a junior analyst asks a practical question: will Claude be able to open calls from other teams that he himself cannot see? He also wonders whether every listed feature will work on his account.

With the Fireflies connector, Claude works with the user's existing Fireflies permissions. It only sees meetings the user can already access, so the analyst's own access in Fireflies sets the boundary, and a meeting closed to him is closed to Claude as well. On his second question, some of the connector's tools depend on the user's Fireflies plan. If a particular action is not available to him through Claude, his plan is one thing to check.